**Replacement for `tool_choice` `any`?**

*I've always guaranteed a tool call by setting `tool_choice` to `any`. I hear Claude Fable 5.2 dislikes that. What's the pattern instead?*

Claude Fable 5.2 rejects both forced modes, `any` and `tool`, with a 400 error, although Claude Opus 5 accepts them. There are two replacements. One is `tool_choice` set to `auto`, an explicit instruction telling the model to call the tool, and `strict: true` on your tools. The other is JSON outputs.

Organizations with customer-managed encryption keys (CMEK) have a narrower path, because neither strict tool use nor JSON outputs is available to them for Claude Fable 5.2. In that case, keep `auto` and the explicit instruction, and validate the tool input in your own code.